The `cloudflared` logs show whether the tunnel has connected in the MCP tunnels quickstart on Claude Platform (research preview). Filter them on macOS or Linux with:

```bash
docker compose logs cloudflared | grep "Registered tunnel connection"
```

In Windows PowerShell, use:

```powershell
docker compose logs cloudflared | Select-String "Registered tunnel connection"
```

Four matching lines are expected. If nothing prints just after `docker compose up -d`, the containers may still be starting, so run the command again.